# Worked Example: Live Captions with the Zoom Video SDK for Web

A developer wants a caption bar that separates text still being transcribed from finished text, and that follows the caption settings. The Zoom plugin for Claude documents five live transcription events for this in its Video SDK for Web events reference.

The text itself comes from `caption-message`, which fires when transcription text is received. Each payload carries `msgId`, `text`, `userId`, `displayName`, `language` and `timestamp`. The `source` field says whether the line is a `'caption'` or a `'translation'`. The boolean `done` is true when the text is final and false when it is interim.

```typescript
client.on('caption-message', (payload) => {
  if (payload.done) {
    // final text
  } else {
    // interim text
  }
  if (payload.source === 'translation') {
    // translated text
  }
});
```

For settings, the developer subscribes to `caption-status`, which fires when caption status changes. Only `autoCaption`, a boolean, is required. The strings `language` and `sessionLanguage`, the number `lang` and the boolean `translationStarted` are all optional, so the handler has to allow for missing values.

Three more events hand over a boolean directly rather than an object, which means there is no field to read:

```typescript
client.on('caption-enable', (isEnabled: boolean) => {});
client.on('caption-language-lock', (isLocked: boolean) => {});
client.on('caption-host-disable', (isDisabled: boolean) => {});
```

The first reports captions being enabled or disabled, the second reports the language being locked or unlocked, and the third fires when the host disables captions.